**Purchased usage credits after a Claude cancellation**

Usage credits that a Claude subscriber has purchased are not refunded when a Pro, Max, or Ultra subscription is cancelled. The credit balance stays on the account. Usage credits can only be used with an active paid plan, however, so once the cancelled plan has ended, the remaining balance can't be spent while the account has no paid plan.